According to the `portfolio-rebalance-review` skill in Anthropic's Claude for Financial Advisors plugin, a custodian such as Schwab covers account registrations, holdings, cost basis and tax lots, and recent flows. It does not cover performance, benchmarks or model/target allocations. The skill also notes that a custodian reports distributions but not RMD (required minimum distribution) status, which comes from the advisor or a manual source.